Claude Science is now part of Claude instead of a separate program. The standalone Claude Science desktop app has closed, and Claude Science is something you turn on inside Claude. With it turned on, Claude writes and runs Python code, R code, and shell commands. People who worked in the old desktop app can add their work to Claude at https://claude.ai/move-claude-science.